# The four branches of a manual Messages API tool loop

A tool loop written with the Anthropic Python SDK has to decide, after every response from Claude, whether to continue or finish. The zoom-tool example in the Claude Cookbook, where Claude can request magnified crops of an image, makes that decision with four branches checked in a fixed order. The skeleton below leaves tool execution to a comment; `ZOOM_TOOL` is the tool definition.

```python
nudged = False
while True:
    response = client.messages.create(
        model=model, max_tokens=8192, tools=[ZOOM_TOOL], messages=messages
    )
    if response.stop_reason == "pause_turn":
        messages.append({"role": "assistant", "content": response.content})
        continue
    tool_calls = [block for block in response.content if block.type == "tool_use"]
    if tool_calls:
        # append the assistant turn, run the tools, append their results
        continue
    if (
        response.stop_reason == "max_tokens"
        and not any(block.type == "text" for block in response.content)
        and response.content
        and not nudged
    ):
        nudged = True
        messages.append({"role": "assistant", "content": response.content})
        messages.append(
            {
                "role": "user",
                "content": "You ran out of output tokens. State your final answer concisely now.",
            }
        )
        continue
    return "\n".join(block.text for block in response.content if block.type == "text")
```

The first branch covers a long turn that was paused. The `stop_reason` field reads `pause_turn`, and the loop resumes by handing the content back unmodified as an assistant message and calling the API again.

Tool calls come second. Any `tool_use` block is executed before the token cap is considered.

The third branch catches a turn that ran out of tokens mid-thought: it has content, yet no text and no tool call. The partial turn goes back along with a request for a concise answer. The `nudged` flag allows this a single time.

Whatever remains is the final turn. Its answer is assembled from all of its text blocks, because models that think can emit several, and the last one does not always hold the answer.